A backend developer wants a script to run whenever Claude Code is about to fetch a web page or call his team's MCP server, but not on every file read. He needs to know what he can filter on.

PreToolUse hooks, which run after Claude creates tool parameters and before the call is processed, match on the tool's name. Built-in names include `Bash`, `PowerShell`, `Edit`, `Write`, `Read`, `Glob`, `Grep`, `Agent`, `Workflow`, `WebFetch`, `WebSearch`, `AskUserQuestion`, and `ExitPlanMode`. Any MCP tool name can be matched too; those names carry an `mcp__<server>__` prefix.

For his goal, he matches `WebFetch` and the names of his server's tools, and he leaves `Read` out. One tool is outside this event's reach: PreToolUse never fires for `EndConversation`, so no hook on this event will see that call.